`IndexError` keeps appearing in an aquarium hobby app. Each fish profile is sent to Claude as one paragraph, the reference comes back with the numbers 0 and 1, and the app tries to fetch paragraph 1, which doesn't exist.

The profiles are `search_result` blocks on the Claude Messages API, and their citations describe a slice of the result's `content` array. `start_block_index` is 0-based and inclusive, while `end_block_index` is exclusive and always greater than the start. A result with a single text block is therefore cited as `start_block_index: 0` and `end_block_index: 1`, and the whole block is returned. Python's slicing follows the same rule:

```python
blocks = [{"type": "text", "text": "Feed this species twice a day."}]
start_block_index, end_block_index = 0, 1
cited = blocks[start_block_index:end_block_index]
```

The citation's `cited_text` is exactly the text of those blocks joined together, so the app can display it directly. It isn't counted toward output tokens.